Ravi, a data analyst, kept seeing an MCP server in Claude Code that his company had approved but that he did not want running on his laptop. He thought he needed the administrator to remove it from the approved list for everyone.

A denylist entry of his own is enough. Claude Code blocks any MCP server matching a `deniedMcpServers` entry in managed settings, user settings, or the `--settings` flag. The denylist is checked before the allowlist (`allowedMcpServers`) and takes precedence, so the server stays blocked even though it is on the allowlist. Ravi adds this to his user settings:

```json
{
  "deniedMcpServers": [
    { "serverUrl": "https://mcp.example.com/*" }
  ]
}
```

An administrator gets the same effect by placing the entry in managed settings. In-process `type: "sdk"` servers registered by the app that started the session skip this check.